**Questions and Answers on Zencoder and the Claude Code SDK**

*Did Zencoder replace its own agent technology with Claude's?*
No. Zencoder, an AI coding agent company, had years of experience building agents, and Anthropic's case study says the Claude Code SDK (also named there as the Claude Agent SDK) complemented those capabilities. Founder Andrew Filev said the SDK let the company rapidly add Claude Code alongside its own agent core. He summarized the benefit: "We could focus on what we do best while leveraging Claude's inference power for the agentic core." What Zencoder does best, by his account, is developer experiences and tool integrations.

*What happened to code quality?*
According to the case study, AI code churn saw a 2x reduction when measured against Zencoder's previous best solution. More accurate code meant less rework.

*Where did the productivity gains come from?*
The case study reports double-digit gains and ties them to bringing AI-first development to production codebases, beyond prototypes alone.

*What was Zencoder working on next?*
When the case study was written, the roadmap aimed to expand autonomous capabilities and enterprise features. Work under way included multi-agent pipelines for complex workflows, remote agents with security-first deployment, and enhanced CI/CD integration for 24/7 autonomous development. Further work on testing and quality assurance was also planned.

*What was Filev's larger aim?*
He wanted enterprise developers to treat AI as a natural extension of their existing work and not as one more system to wrangle. His statement was: "Zencoder wants to change how software gets built by automating the boring stuff so you can focus on what matters."